`sanitizeMessage` is a helper in `utils/validation.js` of the chatbot example in the Zoom plugin, a partner-built Claude plugin in anthropics/knowledge-work-plugins. It enforces a 4096-character limit on message text. Any input that is not a string yields an empty string; a string is trimmed of surrounding whitespace, stripped of control characters, and then truncated.

```javascript
function sanitizeMessage(message) {
  if (typeof message !== 'string') return '';
  return message
    .trim()
    .replace(/[\x00-\x1F\x7F]/g, '')
    .substring(0, 4096);
}
```